Mei committed a credential script's path to her repository's shared Claude Code settings so that every contributor would get a temporary key automatically. A new contributor cloned the project, opened an interactive session, and noticed that the script hadn't run yet.

That is how Claude Code treats `apiKeyHelper`, the setting that names a command to produce the credential for model requests. Its value is a string holding a shell command line:

```json
{
  "apiKeyHelper": "/bin/generate_temp_api_key.sh"
}
```

The key can go in any settings file: user (`~/.claude/settings.json`), project (`.claude/settings.json`), local (`.claude/settings.local.json`), or managed. It is unset by default, in which case no helper runs. In interactive sessions, a command that comes from project or local settings waits until you accept the workspace trust prompt. Mei's command is in project settings, so the contributor has to accept that prompt first.